**Walkthrough: how CRED applied Claude Code to its development process**

Claude Code is Anthropic's command line tool that enables developers to delegate coding tasks directly from their terminal. CRED, a fintech company in India, came to it second. The team first had success with the Claude API, which helped automate parts of its design automation suite, and then went through testing to implement Claude Code. Anthropic's customer story on CRED describes three uses.

**1. Carrying work through the lifecycle.** CRED's developers relied on Claude Code for everything from identifying incremental solutions to writing, testing and committing code. They did so in both new and existing projects.

**2. Breaking down complex tasks.** Claude Code split complex problems into manageable steps while maintaining structured context through features like Claude.md. The story makes a related point about the model: Claude Sonnet 4's ability to turn complex problems into actionable steps proved essential for CRED's workflows. According to the story, Sonnet 4 also outperformed other models in iterative development workflows, particularly the Build-Test-Fix loop, and the resulting accuracy and reliability were critical for a platform handling sensitive financial data.

**3. Documenting repositories.** The tool generated clear, structured documentation for existing codebases, which made them easier to understand and maintain across teams.

**What followed.** "Our execution speed has improved by 2x, allowing us to deliver features and fixes faster," the team reported. With Claude Code powered by Claude Sonnet 4.0, test coverage across existing codebases rose by 10%. Commits also became more reliable through better solution documentation.